**A reviewer doubts the evidence**

During a design review for a crop-advisory app, a colleague objects to the Claude Sonnet 5.5 numbers in the proposal. She asks whether the tested model was the finished one, and whether some other model might have stepped in and produced a share of the answers.

Anthropic's cost-optimization guide for Claude Platform answers both points for its benchmark runs of September 24, 2026. Those runs used a pre-release build of Claude Sonnet 5.5. None of the attempts in them was answered by a fallback model, meaning another model responding in its place, so the results were not blended with a second model's work.

The proposal can state both conditions beside the figures. Because the build was pre-release, and because Anthropic treats all these comparisons as a guide, the developer should also run Claude Sonnet 5.5 on the app's own farmer questions before committing.